**I'm fairly new to stock research and keep seeing Fiscal.ai mentioned for Claude. What does it actually say it's good for, and does it include share prices or only company financials?**

It covers both. Fiscal.ai's listing on the Claude marketplace pairs its fundamental data, the metrics and ratios describing a company's finances, with historical and current market quotes. The listing says this combination enables grounded, audit-ready equity research with "unmatched speed". Equity research means analysing publicly traded stocks. Elsewhere, the listing also says that each figure can be verified through a direct link to the filing it came from. Keep in mind that "unmatched speed" and "audit-ready" are the listing's own characterizations of the Fiscal.ai connector.